**Form Design & Copy: a plugin for form structure and form wording**

Form Design & Copy is a plugin by Automations.app, listed in the Claude plugin marketplace. Its listing describes two jobs, designing website forms and writing conversion-focused form copy, and says that the plugin includes 12 skills for them. "Form copy" means the text that a visitor reads while filling in and submitting a form.

The drafting starts from the user's own material. The plugin works from the user's website URL, and a brand kit can be added, although the brand kit is optional. From these inputs it drafts seven kinds of form: lead capture, email signup, contact, quote request, demo, booking, and event registration.

On the wording side, the listing names five types of text that the plugin writes. Field labels tell a visitor what to enter. CTAs, or calls to action, prompt the visitor to take a step such as submitting the form. Consent copy is the wording with which a visitor gives agreement. Validation errors are the messages shown when an entry is not accepted, and thank-you messages follow a submission.

A quote request form shows how the two jobs meet. The form type is one of the seven that the plugin drafts from a website URL, and its labels, CTA, error messages and closing thank-you text all fall within the copy that the plugin writes.